**Can the daily-brief agent update my preferences by itself over time? I figured it would rewrite them as it learns what I like.**

It cannot edit them. In the daily-brief quickstart from anthropics/claude-quickstarts, which runs as a Claude Managed Agents scheduled deployment, the memory store for preferences is attached with read-only access:

```yaml
resources:
  - path: ./memory_store_preferences.yaml
    access: read_only
    instructions: The reader's preferences. Re-read them every run. Never write here.
```

The `access: read_only` setting limits the agent to reading. The `instructions` text tells the agent what the store holds, asks it to read the preferences again on every run, and tells it never to write there. The agent's writable memory is a separate store, `./memory_store_state.yaml`.